Three things happen all day at a furniture store's shopping assistant: a shopper asks a follow-up question, the product sheets get refreshed, or a different shopper starts chatting. The developer needs to know how much saved prompt survives each event.

The assistant uses prompt caching on the Messages API with `claude-opus-5-6`. It sets `"cache_control": {"type": "ephemeral"}` at four breakpoints: the last tool, the instructions, the RAG documents (the retrieved product sheets) and the final user message. Each breakpoint ends a cache segment.

- A follow-up appends a new turn without changing earlier content, so all four segments are reused.
- A product-sheet refresh with the same tools and instructions reuses the first two segments.
- A different conversation with the same tools, instructions and documents reuses the first three.

A change invalidates its own segment and everything after it, and earlier segments remain valid.